**Who decides where our Claude user profiles are held, us or our cloud provider?**

That depends on how you reach Claude. User profiles, the records that identify each end customer's Claude API traffic, are created in the organization that serves your end customers. If you use Claude through a cloud platform, though, that platform determines which organization holds your profiles and how you send their IDs, so learn its rules before you create the first profile. A related question is whether your own usage needs an organization of its own. Ask your account team about that, or Anthropic support if you don't have an account team.